**Tracing a Managed Agents resource back to the request that made it**

Given an agent ID such as `agent_01Rn9W7qwgEHGV6cNc9Kmgpx` or an environment ID such as `env_01KqmS21fqFhcjWuufz33532` in Claude Managed Agents, you can locate its originating request in your OpenTelemetry backend. The Claude SDK records the newly issued ID as an attribute on the span of the creating call. Search `gen_ai.agent.id` on `anthropic.agents.create` spans for an agent, or `anthropic.environment.id` on `anthropic.environments.create` spans for an environment. These names belong to a beta feature and may differ in later versions.